Comparing the same Claude usage query at 09:05 and again at 09:45 UTC can give different totals for the 08:00 to 09:00 hour. At 09:05 that bucket had only just ended, so part or all of its usage may still have been on the way; usage usually lands within about 30 minutes of a request finishing, sometimes later. Neither query includes the 09:00 hour, since unfinished buckets are withheld. Both effects are normal data freshness in the legacy Usage and Cost API for Claude Console organizations.